Omar inherited a half-finished assistant for a furniture retailer. The product guides were already converted to numbers and stored, and his task was to handle incoming customer questions before anything reached Claude. He planned to convert the questions with whichever embedding model was easiest to call.

In a retrieval-augmented generation (RAG) pipeline, the user's query goes through the same embedding model that was used for the document chunks, so Omar needs to find out which one his predecessor chose. The query embedding is also normalized, meaning scaled to a magnitude of 1.0, just as the chunk embeddings were. In Claude Academy's example, which uses an imaginary two-number model, a question about the software engineering department embeds as [0.1, 0.89] and becomes [0.112, 0.993] after normalization. The vector database is then asked for the stored embedding closest to the query embedding, and that chunk is added to Claude's prompt.